**Q: Can I shut off cloud scheduled tasks for my whole company? We're on Claude Enterprise with Chat and Cowork unified.**

Yes. Use the Scheduled tasks setting in Organization settings. It applies to the new unified Claude experience, which brings chat and Cowork together in one conversation on Enterprise plans and appears in admin settings as Chat and Cowork unified.

Turning Scheduled tasks off has two effects. Scheduled tasks that execute remotely are disabled for your organization, and users can no longer create new scheduled tasks in the cloud. The setting therefore covers both the remotely executing tasks that members already set up and any new cloud tasks they might try to add.